**I keep seeing Qlane mentioned as a Claude plugin. What is it, and what would I actually do with it?**

Qlane is a plugin listed in the Claude marketplace. Its listing describes it as "AI QA that runs your app in a browser on every pull request," where QA means quality assurance testing. According to that listing, a developer can use the plugin for three jobs. The first is to set up a test target. The second is to read what Qlane found on a pull request. The third is to plan tests for a local diff, meaning the changes a developer has made on their own machine.